**Unreadable managed-configuration values in Claude Desktop v1.40609.0**

Claude Desktop v1.40609.0 (2026-08-27), in its third-party (3P) changes, made a managed-configuration value that the app could not read engage its restriction instead of being ignored. Keys such as `disabledBuiltinTools`, `builtinToolPolicy`, `coworkTabEnabled` and `disableBundledSkills` fell back to their restrictive value. An unreadable `managedMcpServers` kept Code sessions restricted to managed MCP servers. An unreadable `isDesktopExtensionEnabled` disabled extensions, and an unreadable `isDesktopExtensionSignatureRequired` required signed ones. A tool-permission value the app did not recognize was applied as `ask` for a built-in tool or `blocked` for a plugin-delivered tool, and was reported as a configuration error.